**Getting a plugin version or its content (Anthropic TypeScript SDK, beta)**

To obtain the content of one version of an organization plugin, request GET /v1/organizations/plugins/{plugin_id}/versions/{version}/content, which the Anthropic TypeScript SDK returns as a `Response`. To obtain the `BetaPluginVersion` object instead, request GET /v1/organizations/plugins/{plugin_id}/versions/{version}. In either call the version goes first; the plugin ID does not belong in the positional slot. The content call is `download` and the object call is `retrieve`, both on the beta resource `client.beta.organization.plugins.versions`.

```ts
const content = await client.beta.organization.plugins.versions.download(version, { ...params });
const info = await client.beta.organization.plugins.versions.retrieve(version, { ...params });
```